**When status and type are not enough**

A food-delivery app's platform team has a shared error handler that branches on HTTP status and error type alone. For sessions run on users' machines, two situations needing opposite responses land in one branch.

The Compliance API's local session endpoints have two 404 responses with the same `not_found_error` type. `Local session not found.` concerns one session ID. `Local sessions are not available.` means the endpoints are unavailable to the parent organization. The message text is what separates them, so this case is an exception to matching on status and type only:

```python
error = body["error"]
if status == 404 and error["type"] == "not_found_error":
    if error["message"] == "Local sessions are not available.":
        action = "keep IDs, retry next run"
    elif error["message"] == "Local session not found.":
        action = "check the list endpoint"
    else:
        action = "review"
```

The last branch matters because messages might be reworded.